**Is a shared Claude chat a live view?**

*I shared a Claude chat with my study group yesterday and then kept chatting in it. I assume they can watch my new messages show up as I go?*

They can't, because the link isn't a live feed. Sharing a Claude chat captures a snapshot, and that snapshot holds every message sent up to the moment you shared, along with any artifacts from that part of the conversation. Whatever you and Claude wrote afterward stays private by default, so your study group sees the chat as it stood yesterday. To bring the later messages in, unshare the chat and then share it once more, which refreshes the snapshot.